**Our app has a "prompt size" gauge fed by `usage.input_tokens` from the Claude Python SDK. It barely moves. Is the field buggy?**

The field is correct, but it measures something narrower than your gauge assumes. When prompt caching is in use, `input_tokens` holds only the uncached remainder, the tokens processed at full price. Tokens written to the cache on this request are counted in `cache_creation_input_tokens`, and tokens served from the cache are counted in `cache_read_input_tokens`. The real prompt size is the sum of all three:

```python
usage = response.usage
prompt_size = (
    usage.input_tokens
    + usage.cache_creation_input_tokens
    + usage.cache_read_input_tokens
)
```

Feed `prompt_size` to the gauge. Reading `input_tokens` alone understates any Claude API prompt that was partly written to or served from cache.